**Turning token refresh on or off for an OAuth vault credential**

Adding token refresh to an existing OAuth vault credential means replacing it, and so does removing refresh later. In both cases Terraform destroys the `anthropic_beta_vault_credential` resource and creates it again, since the Anthropic Terraform provider cannot make this change in place. Refresh settings are optional and apply when the credential supports token refresh. They live in the `refresh` block under `auth.mcp_oauth`.

```terraform
auth = {
  mcp_oauth = {
    refresh = {
      client_id        = "example_client_id"
      refresh_token_wo = "example_refresh_token"
      token_endpoint   = "https://auth.example.com/token"
      token_endpoint_auth = {
        client_secret_post = {
          client_secret_wo = "example_client_secret"
        }
      }
    }
  }
}
```